**Release archive scripts and `ant` version in sandbox images**

The scripts and `ant` version in your release's archive are a prerequisite for file copying in self-hosted Claude Managed Agents on Kubernetes. File copying, part of the preview Files API, moves files in and out of sandboxes. Before turning it on, build every sandbox image with those scripts and that `ant` version, and include the images that you maintain yourself. If an earlier image is still in use, new sandbox pods can't run any session.